`last_id` and `first_id` in a List Invites response (`GET /v1/organizations/invites`, Claude API beta organization API) serve as cursors for follow-up requests. `last_id` is the last ID in the `data` list and can be sent as `after_id` to get the next page. `first_id` is the first ID in `data` and can be sent as `before_id` to get the previous page. Here `$LAST_ID` holds the earlier response's `last_id`:

```bash
curl "https://api.anthropic.com/v1/organizations/invites?after_id=$LAST_ID" \
    -H 'anthropic-version: 2026-10-21' \
    -H "Authorization: Bearer $ANTHROPIC_API_KEY"
```